**Briefing: hotels on LetsFG**

*What it is.* LetsFG, a plugin in the Claude marketplace, compares hotel prices and can book a room in the user's name. Its pitch for hotels is "the same room, for less."

*The price claim.* LetsFG reports the result of its own most recent check, which covered 15 well-known hotels in Paris and New York. It compared its prices against a major booking site under matched conditions: the same dates, the same guests, and taxes included. LetsFG says it came out cheaper on all 15 hotels, typically by 20%. The figure is the company's own and comes from that set of hotels in those two cities.

*What the user sees.* For a hotel, the plugin shows photos, reviews, breakfast, free cancellation and the total the user pays.

*How the price behaves.* LetsFG makes three commitments about money. The price on display is the total paid. The card is charged only once the booking has been confirmed. If a price changes, LetsFG asks the user first.

*A timing constraint.* A hotel room booked through LetsFG is not part of a package with a flight. Flights and hotels are handled as separate bookings, and once one of them has been booked, the other can be booked 24 hours later. Someone arranging both for the same trip therefore has a wait of a day between the two.